**Q: We connected our gateway in Claude Tag's Federated agent access, and it answers 401 or 403 to absolutely everything Claude sends. Even the connection check fails. Where do I start?**

When every request is rejected, including the connection check's token for the **Control subject** (the reserved agent that the check uses), one of your gateway's standard token checks holds a wrong value. There are five candidates: audience, issuer, signing keys, time, and subject. Your gateway's log of the failing check is the fastest way to the cause. If it logs nothing, go through the five checks one at a time. The values to compare against appear in the **Connect a gateway** dialog before you enter an address.